"We signed," reads an email to Lena, who sells bookkeeping packages. Her deal in HubSpot still sits at an earlier point in the pipeline, and she wonders whether a cleanup would move it along for her.

It would not. The deal-stage check in `crm-autopilot`, a skill in Anthropic's small-business plugin, looks at whether recent interactions suggest a deal has moved, for example a proposal sent, a contract signed or a loss to a competitor. Evidence includes explicit language in email or meeting notes such as "we're moving forward," "we signed," or "we went with [competitor]," or a change in meeting cadence.

For the `dealstage` field the instruction is "Flag only — never change stage automatically." Claude surfaces the evidence, here the email, and lets the user decide. Whether the deal changes stage is Lena's call.